Input first, goal second: that is the sequence for a generally worded graded goal on Claude Managed Agents (beta). A goal such as "fixes the reported bug" needs the bug report, so the report is sent as a `user.message` ahead of the `user.define_outcome` event that carries the description and rubric. The two events travel together in a single `initial_events` array on the session create call.